**Q: Do I have to pass an organization ID when listing remote sessions in the Claude Compliance API?**

No. On `GET /v1/compliance/apps/sessions/remote`, which lists sessions such as cloud Cowork and Claude Tag sessions for Claude Enterprise organizations, the default scope is organization-wide. Leave `organization_ids[]` off the request and the results include every claude.ai organization that your Compliance Access Key can read. When you want fewer organizations, add `organization_ids[]` to narrow the listing to the ones you name. The parameter accepts up to 500 values. Treat it as an optional narrowing filter: omitting it gives you the broadest result set available to the key.